A response that your team stores in an Amazon S3 bucket for Enterprise Frontier Safeguards (beta) customer-owned storage can't be written, changed or deleted by the IAM role that reads and lists it under `review-responses/`. The same role has wider rights over other content. It writes, reads and lists Safety Cases under `review-cases/`, writes Safety Notices under `review-notices/` and summaries under `review-summaries/`, and may permanently delete all three kinds. Look for the role name that ends in `review`.